A developer's client has to list everything on a server and read items one at a time just to find a few matching files. He wants to know whether fixing that is something the protocol's standards work has committed to.

It is a success criterion of the Model Context Protocol (MCP) Filesystems Working Group. The group aims for one or more accepted Extensions Track SEPs (MCP proposals) that define:

- scoped listing and directory traversal, going beyond the existing flat `resources/list`
- server-side search, so that a client finds content without listing and reading every resource
- the supported read, write and metadata semantics, including bulk reads of several URIs in one request

The criterion calls for acceptance, and the work may arrive as a single SEP or several. These are goals; the charter last changed 2026-10-27 showed the SEP as "Ideating".